**Device-compliance policy blocking Microsoft 365 access in Claude Desktop**

A Conditional Access policy such as *Require compliant device* looks for a device identity claim in the sign-in. A sign-in without one, for example a browser sign-in where the browser doesn't provide the device identity, gets blocked. To clear it in Claude Desktop on 3P, bring the device and app registration up to the platform's requirements for sign-in through the OS identity broker, and restart the app afterward. The local Microsoft 365 connector surfaces this block as Entra error `AADSTS53003`.